An esports tournament organizer's assistant on `claude-opus-5-6` gets its tools from two servers through the MCP connector, one named `brackets` and one named `streaming`. Once matches begin, reseeding has to stop while the other bracket tools stay available. All the streaming tools should be withdrawn as well.

Mid-conversation tool changes, a Messages API beta, handle both sizes of change. An `mcp_tool_reference` takes `server_name` and `name` and targets one MCP tool. An `mcp_toolset_reference` takes only `server_name` and targets a whole MCP toolset.

```json
{"role": "system", "content": [
  {"type": "tool_removal", "tool": {"type": "mcp_tool_reference", "server_name": "brackets", "name": "reseed"}},
  {"type": "tool_removal", "tool": {"type": "mcp_toolset_reference", "server_name": "streaming"}}
]}
```

The same references work in `tool_addition` blocks to offer the tools again. The request needs a tool-change beta header, and on the Claude API `inline-tools-2026-09-15` is the preferred one.